The `journal-entry-prep` skill in Anthropic's Finance & Accounting plugin lists wrong-period errors and cut-off errors as separate items. A wrong-period error is an entry posted to an incorrect or already-closed period, while a cut-off error is a transaction recorded in the wrong period based on its delivery or service date. The skill also flags duplicate entries, meaning the same transaction recorded twice, and says to check for duplicates before posting.